A custom skill, meaning one that you upload to Claude yourself to teach it your workflow, isn't visible to your colleagues at first. They see it only after you share it, which Team and Enterprise plans allow. Admins get a limited view: the name of the skill and its sharing status are visible to them, while the files inside the skill are not.